**Updating `max_list_cost` in place with the Python SDK**

`max_list_cost` can be replaced on a budgeted Claude Managed Agents (beta) session, which keeps the session capped. The `amount` is a string of US cents, so `"500"` means $5:

```python
updated_session = client.beta.sessions.update(
    session.id,
    budget={
        "type": "limit",
        "max_list_cost": {"amount": "500", "currency": "USD"},
    },
)
print(updated_session.budget.max_list_cost.amount)  # 500
```

Changing is the right choice whenever a limit should remain, because a session whose budget was removed cannot be given another. The new value must exceed the session's consumed list cost.